An integration test for a board-game rules assistant asserts that an agent run capped at $1.25 never costs more than $1.25. It fails now and then by a small margin, and the developer suspects the cap is broken.

The cap is working as designed. In Claude Managed Agents (beta), a session budget is a hard ceiling on list cost, meaning the session's consumption priced at public list rates. The platform enforces it between model requests and does not cut a request off midway. The request that crosses `max_list_cost` finishes first, so the final list cost can end up a fraction above the cap.

The test should assert the actual behavior: with `"amount": "125"` (US cents), the session pauses and goes idle with the stop reason `budget_reached`. If $1.25 is a figure the product must stay under, setting the amount somewhat lower leaves room for that last request.